**Total beginner here. The Claude Desktop installer finished. What do I click to actually get to Claude Code?**

Three steps get you there. Launch Claude, sign in to your account, and click the **Code** tab. That tab is Claude Code in the Claude Desktop app.

From that point you work in a session, which is one conversation with its own chat history. Before your first message, you choose the environment (where Claude runs), the project folder, the model, and a permission mode that sets how much autonomy Claude has. Then type what you want done and press **Enter**.